**Q: I made sure the expected answer isn't in my task prompt. Is that the only place it could slip through to the model?**

No. The eval-audit-and-sweep skill from Anthropic's "Picking the Right Model" workshop checks for label leakage, which means the expected answer or a near-paraphrase of it appears anywhere the model can see. Its audit guide lists five places to look: the prompt, the few-shot examples, the system message, a tool description and any file the agent can read. An exact match is not required, since a near-paraphrase counts as well. The guide notes that leakage is especially common in few-shot setups assembled by copy-pasting from the golden set, the collection of expected answers.